A site safety coordinator fears that a short stoppage with a hazard behind it will sink to the bottom of the daily report, simply because it cost few minutes.

The claude-for-manufacturing plugin in anthropics/claude-plugins-official handles this through `safety_flagged`, a field of its downtime record contract (`downtime-record.md`). It is a required boolean and it defaults to nothing, so each record has to state a value. The `breakdown-diagnosis` skill, which emits the record, must surface a safety implication before any diagnosis, and the contract says that ordering has to survive the handoff. A safety-critical stoppage cannot arrive in a production report as an ordinary line ranked by minutes; the consuming skill, `daily-production-report`, leads with it. The value is written out even when it is false, as in the contract's worked example:

```yaml
safety_flagged: false
safety_reason: "none of the safety triggers shown"
```